**I always thought of Pendo as dashboards for product managers. Is Novus aimed at that same dashboard-reading crowd?**

Not quite. Zain Lakhani, Pendo's Chief AI Officer, said in Anthropic's customer Q&A that Pendo's users "used to be product managers looking at dashboards" and are now product engineers shipping code. Novus, Pendo's product for detecting and fixing usability issues, is built for that "product engineer" persona. Lakhani said most of what Pendo is building now detects what is going on inside an application and cross-references it with the codebase to suggest fixes. His sample case was a drop-off in a funnel: the system looks at the code, notices that a button is positioned below the fold where many users leave, and proposes a fix.